`tunnel.connectTokenSecret`, the Helm value that selects the connect token Secret for a Claude Enterprise MCP tunnel, must stay off its old name once you have switched to a new Kubernetes Secret after a leak. Two actions are ruled out: setting the old name again, and rolling back to a revision that names the old Secret. The reason is that the old Secret holds the leaked token.